Gareth, a head of revenue operations, is drawing up the list of AI tools that his sales staff use. His proposal software sits apart from everything else, and he asks whether it can become part of the same setup.

His proposal software is Loopio, and Loopio's Claude Marketplace listing pitches its plugin on this point. The listing's wording is: "Make Loopio a native part of your AI tech stack - providing a governed backbone for your sales and response workflows." This is the listing's own description of the plugin's role. In practice, the plugin connects Claude to Loopio, so teams can access and manage their content Library and coordinate and respond to Projects with Claude. Gareth would add it through the listing's "Add to Claude" button, and an active Loopio subscription is required.